Pensive offers instructors five capabilities on its Claude-powered platform, according to Anthropic's case study. AI-powered grading halves reviewing time, and calibration systems align the AI's grading with instructor preferences. Classroom analytics provide real-time visibility into student progress. Interactive PDF transformation converts static assignments into dynamic worksheets, while customizable AI policies enforce academic integrity standards.